Some legal references that Claude recalls from model knowledge are stable and familiar enough to need only lower-priority checking: GDPR Art. 22 as a concept, for instance, or the fact that Regulation (EU) 2024/1689 is the EU AI Act. Lower priority does not mean exempt, since they are still to be verified before certifying. In AI impact assessments produced by the aia-generation skill of Anthropic's ai-governance-legal plugin (claude-for-legal repository), these references carry the tag `[settled]`.